**How do I run my own plugin marketplace for Claude? Do people need Claude Code to use it?**

A marketplace is a Git repository with a `marketplace.json` file that lists your plugin. Add the plugin to that file, then give people the repository's URL. Anyone who has the URL can add the marketplace, and Claude Code isn't required, because there are two ways in:

- In claude.ai, from their plugins page (https://claude.ai/customize/plugins/yours), by selecting **Add > Add marketplace**.
- From the Claude Code command line.

Running your own marketplace is a separate distribution route from Anthropic's directory, which takes submissions through the developer portal, and from organization rollout by a Team or Enterprise Owner.